Before an admin creates any workspace in a Claude Platform organization, the needs for billing, access control and usage tracking should shape a plan. A label like "Dev - Internal Tools" or "Production - Customer Chatbot" then tells colleagues what each workspace is for. Spend and rate limits guard against surprise costs and keep resource distribution fair. Ongoing upkeep has two parts: auditing membership from time to time, and watching consumption per workspace through the Usage and Cost Analytics API. Together these habits are the recommended best practices for workspaces.